# Runbook: a full export of Claude Academy enrollments

An enrollment records one member's place in one Claude Academy course. To copy every listed enrollment out of a Claude Enterprise organization, follow these steps with the Admin API.

**1. Get the right credential.** The job needs an active Enterprise Admin API key that carries the `read:academy` scope. Create it in claude.ai, inside the Claude Enterprise organization whose enrollments you are exporting. Neither a Console Admin API key nor a Developer API key is accepted.

**2. Choose page size and order.** The endpoint is `GET /v1/organizations/academy/enrollments`, and none of its parameters is required. A bare request returns 20 enrollments, sorted by `created_at` in `desc` order. For an export, raise `limit`, which accepts 1 to 1,000, and set `order=asc` if the oldest enrollments should come first:

```
GET /v1/organizations/academy/enrollments?limit=1000&order_by=created_at&order=asc
```

The only other value for `order_by` is `updated_at`.

**3. Follow the pages.** Each response has a `next_page` value. Pass it as `page` in the following request, and repeat the filters and order from the first request:

```
GET /v1/organizations/academy/enrollments?limit=1000&order_by=created_at&order=asc&page=<next_page>
```

The export is finished when `next_page` comes back as `null`.

**4. Keep requests sequential.** This endpoint enforces a rate limit of its own, on top of the general Admin API rate limit. A 429 response means that the organization sent too many requests. Read the `retry-after` header, pause for that many seconds, and resend the request. Send one request at a time instead of running several in parallel.